After a successful Admin API call, a developer at a board-game rules assistant searches the Claude Console for "External Storage" and Google Cloud for the new bucket. Neither search finds what was expected.

Both results are normal when setting up customer-owned storage, the Enterprise Frontier Safeguards (beta) feature on Claude Platform that keeps a workspace's Sealed Safety Data in a bucket in your own cloud account. Registering a Google Cloud Storage bucket only tells Anthropic which bucket you intend to use, which lets the Claude Console fill in your Terraform commands. The call produces an External Storage, meaning Anthropic's record of the bucket, and the Claude Console labels that record a storage destination.

Google Cloud gains nothing from the registration. The real bucket appears once the developer downloads `customer-bucket-setup-gcs.tf` from the Claude Console and applies it with Terraform.